To find out which API key changed the plugin version that members are served, a Claude Enterprise administrator looks for a `claude_plugin_served_version_updated` event and reads the `apikey_` ID of its `api_actor`. The Plugins API emits events like this one for its writes, apart from writes that leave every field and setting unchanged. Those events are queried through the organization's Compliance API Activity Feed.